`next_page` is the pagination token in responses from the Claude Compliance API's `GET /v1/compliance/apps/code/artifacts`. A client sends it back as the `page` query parameter to get the following page. The token is opaque: it should not be parsed or interpreted, since its format may change without notice. Pages can be short or empty while `next_page` is still set, and `has_more`, which reports whether `next_page` is set, may be true when the next page is empty. Continue until `next_page` is absent.

```bash
curl -G https://api.anthropic.com/v1/compliance/apps/code/artifacts \
    --data-urlencode "page=cGFnZV90b2tlbl9leGFtcGxlXzE3MzQ1Njc4OTA=" \
    -H 'anthropic-version: 2026-10-21' \
    -H "Authorization: Bearer $ANTHROPIC_COMPLIANCE_API_KEY"
```